**Q: My PR to anthropic-sdk-ruby bumps `sorbet` in the lockfile. Anything extra to do?**

Run the full `rake typecheck` and fix whatever it reports in `rbi/`, the directory of Sorbet signature files, within that same PR. The repository's CLAUDE.md asks for this whenever the lockfile's `sorbet` version moves. The rule comes from past experience: Sorbet upgrades have turned `.rbi` output of the Anthropic Ruby SDK that was previously valid into errors for downstream users of Tapioca, which reads those `.rbi` files. The version change and the signature fixes therefore belong together, with nothing left for a follow-up PR.